**The look-back window is 4 hours, so I scheduled the Security posture job every 4 hours to avoid overlap. Sensible?**

The window length and the schedule are separate settings, and the overlap is intended. Run the 4-hour read of the Compliance API Activity Feed as often as your SIEM's alerts need, for example every 5 minutes. Each run looks back the full 4 hours, which lets it pick up a Security posture activity that became queryable late with a `created_at` in the past.

Because consecutive runs cover much of the same period, they return many of the same activities. Deduplicating on each activity's `id` is therefore required: check it against the IDs you have stored and skip the ones you already hold.